The login step of Anthropic's Verification Portal requires an Anthropic account. An end customer who follows your enrollment link for their Claude Platform user profile, and who has no account for the Claude Console or claude.ai, creates one there. The portal maintains its own login session, apart from the Claude Console and claude.ai sessions. Anyone belonging to several Anthropic organizations picks which organization to link.